A bakery manager likes the idea of software that acts on her inbox, but one worry holds her back: could it write to a flour supplier or buy something without her seeing it first?

For Claude Duet, Anthropic's proactive agent that checks connected tools and picks up tasks without waiting to be asked, the answer has two parts. According to Anthropic, Claude Duet is built to check with the user before taking important actions, and Anthropic names sending an email and making a purchase as examples. Anthropic also states that it won't always ask first. The example Anthropic gives is a task the user has scheduled: when Claude Duet runs one, it may proceed without checking. If the manager schedules a task, she should not count on being asked for approval when it runs.